The flag combination `--transform id -r` reduces the output of a list endpoint in Anthropic's `ant` CLI to IDs alone. `--transform` takes a GJSON path, here `id`, and together with `-r` the result is one bare ID on each line. That format composes with `xargs`. As an example, this pipeline retrieves every listed Claude Managed Agents agent (beta):

```sh
ant beta:agents list --transform id -r | xargs -I{} ant beta:agents retrieve --agent-id {}
```